**For Claude Opus 5.6 and Claude Fable 5.2, which benchmarked languages fall under 99% of English?**

On zero-shot Global-MMLU, a multilingual extension of the MMLU test set, the list is short. Claude Fable 5.2 has one such language, Yoruba at 98.5%; every other listed language holds at least 99.2% of its English score. Claude Opus 5.6 has three: Bengali at 98.8%, Swahili at 98.4% and Yoruba at 97.2%. The remaining listed languages are at 99.0% or above for Opus 5.6.

Each percentage is measured against that model's own English score, so the numbers show how evenly one model performs across languages and do not rank Fable 5.2 against Opus 5.6. Gaps under about 1 percentage point are within measurement noise.